`web_search_20260318` is the first Claude API web search tool version that accepts `response_inclusion`; neither `web_search_20250305` nor `web_search_20260209` takes the parameter. The `tools` array below suits an agentic workflow with no use for raw search content. It tells the API to leave out the nested `server_tool_use` and result block pairs that a completed code execution call in the same response consumed. Results from direct calls and from paused code execution calls still come back in full.

```json
{
  "tools": [
    {
      "type": "web_search_20260318",
      "name": "web_search",
      "response_inclusion": "excluded"
    }
  ]
}
```